**Q: Can I take a shortcut in Claude Managed Agents and say `stop_details` is null means success, anything else means refused?**

Only half of that shortcut holds. Claude Managed Agents sets `stop_details` to `null` on every turn that wasn't refused, so a non-null `stop_details` appears only on refused turns. The other direction fails. A `null` value doesn't prove that the turn went through, because `stop_reason.type` can be the only sign of a refusal. A turn with `stop_details: null` and a `stop_reason.type` of `refusal` is a refused turn, and your shortcut would record it as a success. When the `session.status_idle` event arrives, read both fields and treat the turn as refused if `stop_reason.type` or `stop_details.type` is `refusal`.